**First week with Claude here. New teammates keep forgetting to add the region parameter to their Messages API calls. Is there a set-it-once option?**

Yes: give the workspace a default inference geo. Inference geo is the geography where the model runs, either `"us"` or `"global"`, and the Messages API offers two ways to control it. One is sending `inference_geo` on each `POST /v1/messages` request, which is what your teammates are forgetting. The other is the workspace setting `default_inference_geo` in the Claude Console, which needs no edits to individual calls.

The workspace route isn't open on Claude Models on Google Cloud (Anthropic managed), where a workspace's inference geo settings are not configurable. US-only inference on Claude 4.6 and later models costs 1.1x the standard rate.